Three benefits follow when each screening score comes with the words behind it. The owner can object to a specific point instead of vaguely, a candidate who asks why can be given an explanation, and a score with nothing to quote shows up immediately, which keeps the ranking honest. To get these, Anthropic's hiring-screener skill (small-business plugin) has Claude pull a quotation from the application for every job-post criterion and present it beside the score for each candidate shown. Without quoted evidence, the skill counts a score as only an impression.